**Q: Sunset Boulevard theme, anthropics/skills repo: hex codes?**

Sunset Boulevard, a theme in the theme-factory skill of Anthropic's anthropics/skills GitHub repository, has four colors:

- Burnt Orange: `#e76f51`
- Coral: `#f4a261`
- Warm Sand: `#e9c46a`
- Deep Purple: `#264653`

Each color has its own job. Burnt Orange serves as the primary accent, Coral as the secondary warm accent, Warm Sand covers highlighting and backgrounds, and Deep Purple supplies dark contrast and text. The codes are recorded in `skills/theme-factory/themes/sunset-boulevard.md`, which names golden hour sunsets as the inspiration for the theme.